**Q: My Claude Code GitLab job has `GITLAB_OIDC_TOKEN`. How do Google's auth libraries find it for Agent Platform access?**

They read it from a file. The example job for Claude Code in GitLab CI/CD (beta) on Google Cloud's Agent Platform saves GitLab's OIDC token to `/tmp/oidc_token`, then writes a Workload Identity Federation credential configuration in `before_script`:

```bash
printf "%s" "$GITLAB_OIDC_TOKEN" > /tmp/oidc_token
cat > /tmp/cred.json <<EOF
{
  "type": "external_account",
  "audience": "//iam.googleapis.com/${GCP_WORKLOAD_IDENTITY_PROVIDER}",
  "subject_token_type": "urn:ietf:params:oauth:token-type:jwt",
  "token_url": "https://sts.googleapis.com/v1/token",
  "credential_source": {
    "file": "/tmp/oidc_token"
  },
  "service_account_impersonation_url": "https://iamcredentials.googleapis.com/v1/projects/-/serviceAccounts/${GCP_SERVICE_ACCOUNT}:generateAccessToken"
}
EOF
```

The `credential_source` entry tells the libraries which file holds the token. `GCP_SERVICE_ACCOUNT` is the service account email, and `GCP_WORKLOAD_IDENTITY_PROVIDER` is the provider resource name without the `//iam.googleapis.com/` prefix.